The `max_tokens` parameter of a Claude API call deserves a check when content moderation is done in batches, meaning several user messages assessed in one prompt. Its value might need to be increased to accommodate longer responses. There is a ceiling to keep in mind, because each model has a maximum number of tokens it can output. Anthropic's Python batch example, using `claude-haiku-4-5-20251001`, raises the setting this way:

```python
max_tokens=2048,  # Increased token limit to handle batches
```